The maker of a relay for farm-equipment dealers maps every Claude API response onto a tidy schema of its own. Anything the schema lacks, or anything that looks empty, disappears before the dealer's app sees it.

Two casualties matter on Claude models with preserved thinking, such as Claude Sonnet 5.5. The first is a thinking block whose text is empty. That block is complete: its `signature` carries the reasoning in encrypted form. The dealer's app has to send back each response's whole `content` array in order, empty-text thinking blocks included (a turn holding a `fallback` block follows a separate rule), and it cannot resend what it never received. The second casualty is the `input_transformations` array.

A library, proxy or gateway should return both items to the caller, so the relay's schema needs room for each.